**Do I need a database or claims backend running to try the Cookbook's Claude API cost notebook?**

No. "Cost Optimization on the Claude API" mocks a real production backend without the underlying infrastructure. It reads synthetic data from four CSV files in its `assets/` directory: `claims.csv`, `repair_parts.csv`, `damage_photos.csv` and `prior_claims.csv`. Python's `csv.DictReader` does the loading, for example:

```python
import csv

with open("assets/claims.csv") as f:
    CLAIMS = {r["id"]: r for r in csv.DictReader(f)}
with open("assets/repair_parts.csv") as f:
    PARTS = list(csv.DictReader(f))
```

Photos are grouped by `claim_id` and prior claims by `policyholder_id`. This data is the environment context that the Acme Insurance claims adjuster agent works with. You do need an Anthropic API key in a `.env` file, and a full run costs about $40 in API credits.